After finishing a tutorial notebook on agent-driven code review, a DevOps engineer named Marcus has a practical complaint. The notebook walked through a single pull request, and he wants to see the complete application, including the piece that plugs into GitHub automation.

The notebook he ran is "Unblocking code review with the Claude Agent SDK" in Claude Cookbooks, which follows one pull request through finding, proving and fixing bugs. The full app lives in a different GitHub repository: it is `pr-review-crew` in anthropics/claude-quickstarts, at https://github.com/anthropics/claude-quickstarts/tree/main/pr-review-crew.

That app includes triage, a skeptic, review, repair and a GitHub Actions workflow. Marcus should therefore look in claude-quickstarts for the workflow and those parts. The names differ slightly: the cookbook directory is `pr_review_crew` with underscores, while the quickstart directory uses hyphens.